**Q: Our identity provider puts a number and a boolean in its tokens. Can an Anthropic federation rule check those in the simple key-value list of claims?**

No, `match.claims` handles only string-valued claims. It is a map of exact-match `{claim: value}` pairs, checked against the top-level claims of the verified JWT (JSON Web Token), and the `anthropic_federation_rule` data source in the Anthropic Terraform provider types it as a map of strings.

For your numeric and boolean claims, the rule needs `match.condition`, a CEL expression over the claims. The two fields can sit in the same `match` block, with string claims in `claims` and the rest in `condition`. All populated matcher fields must pass before the rule applies.